Whether to send a new plugin packed or unpacked depends on what your HTTP client can do with multipart file names. An unpacked upload to a Claude Enterprise organization uses a separate part per file, and every part must be named with its path within the plugin. The manifest is located under a name like `.claude-plugin/plugin.json`, but not under the bare `plugin.json`. A client unable to control those paths should send a lone `.zip` or `.plugin` archive. Both styles go in `files[]`, a field of the `multipart/form-data` body for the Plugins API call `POST /v1/organizations/plugins`.